Marta runs a two-day training workshop and already has a session tracker that Claude built for her. She wants to see the schedule laid out by hour, and her plan is to copy each row into her Google calendar by hand.

Claude can do that step itself. With Google Calendar connected, Claude can create calendar events from an event tracker and add them directly to her Google calendar. Continuing the same conversation, she can write the following, filling in her dates:

```
Create calendar events for each confirmed speaker session on
[conference dates]. Extract the speaker name, session title, and
duration from the tracker and create a basic schedule into my
calendar so I can start visualizing logistics.
```

The Google Calendar connection has to be in place for Claude to add the events.